To get a Claude Code cloud session running on your own host, you begin in the browser. Start a session at claude.ai/code and make two choices. The repository for a first test should be one the runner host can clone over its HTTPS URL with no credential prompt, or a public one. The environment should be your self-hosted environment (public beta for Team and Enterprise plans), which appears next to the Anthropic-hosted options in the environment picker.